The comps-analysis skill in Anthropic's anthropics/financial-services repository tells Claude to verify a comparable company analysis with the user step by step. After setting up the structure, Claude shows the header layout before filling data. Once raw inputs are entered, it shows the input block and confirms sources and periods before building formulas. Calculated margins are sanity-checked with the user before valuation begins, and the valuation multiples are confirmed as reasonable before statistics are added. Building the entire sheet end-to-end and then presenting it is ruled out.